**Q: The Remote Control banner disappeared from Claude Code in VS Code. Where did it go, and how do I toggle the feature?**

It became a pill in the footer. Claude Code 2.1.251 (August 28, 2026) replaced the VS Code Remote Control banner with a footer pill that was shown while Remote Control is on or has failed. The pill opened the session on claude.ai/code. To turn Remote Control on or off, that release pointed to a slash command:

```
/remote-control
```

Because the pill also appeared after a failure, seeing it did not always mean Remote Control was working.